Teams that already describe their data with schemas often ask whether those definitions can drive Claude's response format. Structured outputs on the Claude API, which constrain replies to a schema passed in `output_config.format`, do accept the standard format, with conditions attached. The schema has to stay within the documented limitations and within the complexity limits, so an existing definition is worth comparing against both before reuse. The standard in question is JSON Schema.